**List Telemetry Destination Workspaces on Claude Platform on AWS**

List Telemetry Destination Workspaces, the beta endpoint that reads a telemetry destination's workspace list, is reached on Claude Platform on AWS at `aws-external-anthropic.$AWS_REGION.api.aws`. The request is signed with AWS SigV4 through curl's `--aws-sigv4` option. It passes the access key pair with `--user`, the session token in `x-amz-security-token`, and a workspace ID in `anthropic-workspace-id`.

```bash
curl https://aws-external-anthropic.$AWS_REGION.api.aws/v1/organizations/telemetry_destinations/$DESTINATION_ID/workspaces \
    -H 'anthropic-version: 2026-10-21' \
    --aws-sigv4 "aws:amz:$AWS_REGION:aws-external-anthropic" \
    --user "$AWS_ACCESS_KEY_ID:$AWS_SECRET_ACCESS_KEY" \
    -H "x-amz-security-token: $AWS_SESSION_TOKEN" \
    -H "anthropic-workspace-id: $ANTHROPIC_AWS_WORKSPACE_ID"
```